Text values in the YAML settings file of a self-hosted Claude Managed Agents server need quotes when they resemble a number or a boolean. For example, write the text 0123 like this:

```yaml
"0123"
```

Without the quotes, two outcomes are possible. The server might fail to start, or Helm, which carries the settings on Kubernetes as the chart's `server.config` value, might alter the value and report no error.